Nineteen Claude models can run code that calls your tools from a code execution container. The only Haiku among them is `claude-haiku-5-5`. Sonnet contributes `claude-sonnet-4-6`, `claude-sonnet-5`, `claude-sonnet-5-5` and `claude-sonnet-5-6`. From Opus come `claude-opus-4-5-20251101`, `claude-opus-4-6`, `claude-opus-4-7`, `claude-opus-4-8`, `claude-opus-5`, `claude-opus-5-5` and `claude-opus-5-6`. The Mythos entries are `claude-mythos-preview`, `claude-mythos-5`, `claude-mythos-5-1` and `claude-mythos-5-2`, and the Fable entries are `claude-fable-5`, `claude-fable-5-1` and `claude-fable-5-2`. Together they form the supported model list for programmatic tool calling on the Claude API.